**Which desktop actions a TypeScript computer driver can serve**

For the keyboard, a driver can offer `key`, `hold_key` and `type` (implemented as `type_`). For the mouse there are `cursor_position`, `mouse_move`, `left_mouse_down`, `left_mouse_up`, `left_click`, `left_click_drag`, `right_click`, `middle_click`, `double_click`, `triple_click` and `scroll`. The rest are `wait`, `screenshot` and `zoom`. What the model sent arrives as `input`, and each tool's contract is the doc comment on its `BetaComputer<Tool>Input` type. All seventeen are overridable methods of the Anthropic TypeScript SDK's beta class `BetaAbstractComputerToolset20260801`.

```ts
import type { BetaComputerLeftClickInput, BetaComputerTypeInput } from '@anthropic-ai/sdk/resources/beta';
```